Matching an auto-connect (enterprise managed authorization) token exchange for an MCP server against identity provider logs or authorization server logs calls for the JWT ID of the identity assertion that was presented. The Claude Compliance API supplies that ID, when an assertion was issued, in the optional `assertion_jti` field. The authorization server on the other end of the attempt is identified by its issuer identifier in the optional `authorization_server_issuer` field. Both belong to the `mcp_server_managed_auth_token_exchanged` activity returned by GET `/v1/compliance/activities`.